**Questions and answers about the Excalidraw MCP app for Claude**

*What can a person ask Claude to do with the Excalidraw MCP app?*

A person can ask Claude to create diagrams in a hand-drawn style using Excalidraw. The app's listing in the Claude marketplace says these come "with smooth viewport camera control and interactive fullscreen editing."

*Is this app the official one?*

Yes, by its own description. The marketplace entry, titled simply Excalidraw, calls it the official Excalidraw MCP app. MCP is short for Model Context Protocol, and the entry sums the plugin up as an MCP for creating interactive hand-drawn diagrams in Excalidraw.

*Where does the work take place?*

The listing says that the app lets its users build interactive visual applications "right in Claude."

*How many tools does the app provide, and what are they called?*

There are five. Two form a checkpoint pair, `save_checkpoint` and `read_checkpoint`. The remaining three are `read_me`, `create_view` and `export_to_excalidraw`.

*Does the listing mention editing as well as creating?*

It mentions both. Besides having Claude create a hand-drawn style diagram, the user gets editing that the listing describes as interactive and fullscreen, together with smooth control of the viewport camera.

*How is the plugin added?*

The Excalidraw page in the Claude marketplace has a link labeled "Add to Claude", and it opens in a new tab.